Marisol, a help desk technician at a university, gets a ticket from a researcher: the menu he used to set up his inference provider in Claude Desktop has vanished, and he needs to edit the settings.

After Claude Desktop starts on an applied third-party configuration, the in-app configuration window reopens through **Developer → Configure Third-Party Inference…**. When the **Developer** menu is gone, Marisol has him choose **Help → Troubleshooting → Enable Developer Mode** again. The menu comes back, and Developer Mode then stays on.

One setting blocks this route. If the configuration sets `developerModeEnabled` to `false`, neither the **Enable Developer Mode** item nor the **Developer** menu appears. Should the researcher report that both are missing, that key is the one for Marisol to check.